# Shift handover: the leftover `mcpServers` entry on our Claude Enterprise MCP tunnel

Tomas, here is where the Helm tunnel stack stands. Our install name is `tools-tunnel`, so the commands below use it where a default install uses `mcp-tunnel`.

**State now.** The running stack has the address of our network's HTTP forward proxy. In `values.yaml` you will find that proxy under `networkPolicy.egress.mcpServers`, next to our real MCP servers. It is only a temporary entry. Its IP ranges and port are meant to end up in `networkPolicy.egress.anthropic`.

**Why I stopped.** The rollout was still showing an old pod, so I could not finish running the tunnel client's `doctor` command on each pod. The egress edit has to wait until every pod is confirmed to use the forward proxy.

**Once all pods pass, in this order:**

1. Give `networkPolicy.egress.anthropic` the forward proxy's IP ranges and port.
2. Delete the forward proxy from `networkPolicy.egress.mcpServers`. Remove only that entry and leave our MCP servers in place.
3. Apply the change to the running stack. The pods then have no direct route to Anthropic.

**Then check the connection.** The first command lists the gateway pods, and the second filters the tunnel client's log:

```bash
kubectl -n tools-tunnel get pods -l app.kubernetes.io/component=gateway
kubectl -n tools-tunnel logs -l app.kubernetes.io/component=gateway -c tunnel-client --prefix --tail=-1 |
  grep -E "relay authenticated|at capacity"
```

You want `2/2` under `READY` on each pod, our route names in the `relay authenticated` lines, and no `at capacity` line.